**External sharing and Email invitations outside your organization**

External sharing and Email invitations outside your organization are two separate settings in Organization settings > Artifacts on Claude Team and Enterprise plans. They control what users can share outside the organization. External sharing lets users share artifacts with anyone who has the link. Email invitations outside your organization lets users invite specific outside people to an artifact by email. Turning on one doesn't turn on the other.